An inventory-forecasting startup suspects that its history builder sometimes edits old messages. On Claude Haiku 5.5, such a request may go through without complaint, leaving Claude to work from reasoning about content that has since changed. The team would prefer a loud failure they can catch every time.

Editing an earlier message, `system`, or `tools` makes later thinking blocks fail the Claude API's prefix check. To turn every failure into an error, send the beta header `thinking-binding-controls-2026-08-01` and set `thinking.block_binding.prefix_mismatch_behavior` to `"error"`:

```json
"thinking": {
  "type": "adaptive",
  "block_binding": {"prefix_mismatch_behavior": "error"}
}
```

The API then rejects a failing request with a 400 error, and the error names the first invalid block. Because the setting covers only the request that carries it, the team includes it on every request. Thinking must be on, since sending the setting with thinking off is itself a 400 error.